**Q: Got my boto3 client and my message ready. Which method sends it to Claude on Bedrock?**

Call `converse` on the Bedrock Runtime client. Give it `modelId`, which specifies the model to run, and `messages`, a list containing your user message. Here is the complete Python request to Amazon Bedrock, using the inference profile ID for Claude Haiku 4.5:

```python
import boto3

client = boto3.client("bedrock-runtime", region_name="us-west-2")
model_id = "us.anthropic.claude-haiku-4-5-20251001-v1:0"

user_message = {
    "role": "user",
    "content": [{"text": "What's 1+1?"}]
}

response = client.converse(
    modelId=model_id,
    messages=[user_message]
)
```

AWS credentials must be set up beforehand, or the request stops with `NoCredentialsError`. The returned `response` includes a lot of metadata, and the generated text is at `response["output"]["message"]["content"][0]["text"]`.